A site reliability engineer added an extra beta header value to a Claude Managed Agents environment some time ago, and the API has now stopped accepting it. In the Anthropic Terraform provider (public beta), such values sit in the `betas` argument of `anthropic_beta_environment`, a list of strings sent in the `anthropic-beta` header. They go out in addition to `managed-agents-2026-04-01`, which is always sent, and in addition to the provider's own `betas`.

The documented fix for a value that is no longer accepted is to correct the list and run:

```shell
terraform apply -refresh=false
```

She need not worry that the edit will rebuild the environment, because changing only the `betas` list updates the resource in place. There is also no need to list `managed-agents-2026-04-01` herself.